Independent audits, where conducted, serve to ensure that monitoring is performed consistently across every participating site, and, when a separate clinical monitoring plan (CMP) exists, that monitors follow it. A protocol writer records the choice with the placeholder "<will/will not>". That placeholder occurs in both alternative example texts, one written for use with a CMP and one for use without, in Section 10.1.7 of the NIH/FDA protocol template bundled with the clinical-trial-protocol skill in the anthropics/healthcare repository.